The policy `anthropic-media-erasure` defines everything that `anthropic-efs-${RoleDigest}-media-erasure` may do (RoleDigest is the stack's 20-character value) in Anthropic's Enterprise Frontier Safeguards (EFS) CloudFormation template for a customer-held Amazon S3 bucket. `ListMediaVersions` allows `s3:ListBucketVersions` for the prefixes `media/*` and `safeguards-data/media/*`, and the other statement is:

```yaml
- Sid: HardDeleteMediaVersions
  Effect: Allow
  Action: s3:DeleteObjectVersion
  Resource:
    - Fn::Sub: "${RetentionBucket.Arn}/media/*"
    - Fn::Sub: "${RetentionBucket.Arn}/safeguards-data/media/*"
```

Anthropic's media purge uses the role for these two actions and nothing else.